At a logistics company, platform administrator Sofia routes developers' Claude Code traffic through an internal server and hands out tokens for it. Developers report that `/import` is unavailable, and restarting doesn't bring it back.

`/import` relies on feature flags, which Claude Code fetches from Anthropic to turn some features on. Sofia's setup combines three conditions: Claude Code authenticates with `ANTHROPIC_AUTH_TOKEN`, there is no API key, and `ANTHROPIC_BASE_URL` points at a host other than Anthropic's, here an LLM gateway. In that combination, Claude Code has no credential to fetch the flags with, so sessions after the first also start without freshly fetched flags.

To check the host, a developer on macOS, Linux or WSL prints the variable in the shell that launches `claude`:

```bash
echo $ANTHROPIC_BASE_URL
```

The value can also come from the `env` key of a `settings.json` file, so Sofia checks there too.